`expiresInSeconds: 86400` gives a Claude Files API file a one-day expiry, counted from the upload. The object returned by `$client->files->upload()` in the Anthropic PHP SDK (0.43.0 or later, no beta header) exposes the resulting time as `expiresAt`, which the last line formats and prints:

```php
use Anthropic\Core\FileParam;

$temporary = $client->files->upload(
    file: FileParam::fromString($content, 'report.txt', contentType: 'text/plain'),
    expiresInSeconds: 86400,
);
echo $temporary->expiresAt?->format(DATE_ATOM), "\n";
```

The `?->` operator is there for files with no expiry, whose `expiresAt` is `null`.